`mcpdod`, the background connection daemon of the `mcpdo` command in MCP Inspector v2, writes OAuth state and secrets through the same `oauth.json` file and secret store as the other Inspector clients. The Inspector's secret storage rules apply to it unchanged: secrets go to the OS keychain when there is one, and otherwise to a file that is plaintext unless you supply a key. On a host without a keychain, mcpdo falls back to the shared `secrets.json` file and never automatically to the memory store, although an explicit `MCP_INSPECTOR_SECRET_STORE=memory` still wins.